After a coffee break, a freelance web developer returns to her desk. She had left Claude Code working toward a finish line she set earlier, and it is still running. She wants to know how long it has been at it, how many rounds it has taken, and how much it has consumed.

Those three figures appear on screen. While Claude Code's `/goal` command is running, an overlay shows the elapsed time, the number of turns, and the tokens used. The `/goal` command takes a completion condition, such as all tests passing, and keeps Claude looping across turns until the condition is true.

To check on the run, the developer reads the overlay. Elapsed time answers how long the goal has been running, turns answers how many rounds Claude has taken, and tokens answers how much has been used so far.